A chat or session that began before a claude.ai project was upgraded to the new projects experience doesn't move with the upgrade. For anyone tracking usage with project tags (beta API), what matters is when the chat or session started. If it started earlier than the upgrade, its usage is attributed to the archived classic project and the tags on that project.